Run length decided whether the prune and compaction paid off in Anthropic's triage-agent measurement on Claude Sonnet 5, dated August 19, 2026. Each lever was added to a job that already had prompt caching and input trimming on. The prune, which rewrites oversized search results, had no effect on the 20-issue job and made the long variant 39% cheaper. Compaction, which runs once input reaches a set token count, went from 7% cheaper to 32% cheaper. Anthropic counts any change below 10% as no change, so the 7% figure is not treated as a saving.